Priya builds the front end for a small booking website. Her designer keeps every screen in Figma, and Priya spends her mornings switching between the design file and her editor, copying measurements by hand. She already uses Claude Code and wonders whether it can simply look at the designs itself.

The Figma plugin is made for this. It appears in the Claude plugin marketplace on claude.com, at claude.com/marketplace/plugins/figma, and it connects Claude Code directly to a user's Figma design files. Its stated purpose is to bridge the gap between design and development: the coding tool reaches the design file where the work was drawn. Priya would share a Figma URL with Claude and ask it to implement the design.